**Claude Tag: "this thread's earlier session can't continue here"**

Claude Tag, the Claude app in Slack, can post the notice "This channel is now shared with another organization through Slack Connect, so this thread's earlier session can't continue here". Slack Connect is how a Slack channel is shared with another company. The notice tells you that Claude was already working in this thread before the channel became shared. To resolve it, start a new thread and mention `@Claude` there.